Dispatch code in an application that declares bash, a text editor and desktop control together needs a way to route each call. For desktop calls, check for `"toolset_name": "computer"`, then read `name` to learn which member tool to run, as in this block from `claude-opus-5-6`:

```json
{
  "type": "tool_use",
  "id": "toolu_01WkoTUvSHDzTBu2xnGk8Ep8",
  "name": "left_click",
  "toolset_name": "computer",
  "input": { "coordinate": [512, 742] }
}
```

Loop over the whole response, because the `computer_toolset_20260801` computer use toolset often yields multiple `tool_use` blocks per turn (a batch action).